# How to Create a Claude Skill by Talking to Claude

A skill teaches Claude a process that it can reuse in later chats. These steps produce one through conversation, with Claude writing the files.

1. **State the goal in a new chat.** A sentence such as "I need a skill that knows how to analyze customer feedback" is enough to begin. Ask Claude for guidance if you don't know what else to include.

2. **Share what shows your approach.** Upload templates, examples of work you are proud of, brand guidelines and data files that you reference. Name any connected tools that Claude should use.

3. **Answer Claude's questions.** Some concern concrete usage, such as "Can you give examples of when you'd use this skill?" Others concern your process, such as "What makes output good for this type of work?" Write answers detailed enough that a capable person who is new to your approach could follow it.

4. **Let Claude build.** Claude loads a skill-creator skill so that the structure follows best practices, and you can see this by opening the steps Claude took. It writes `SKILL.md`, the instruction file that every skill needs, arranges your materials, generates code for operations that have to happen consistently, and packages the result as a skill file.

5. **Save the skill file.** In your skills, you can view the ones you have and add or remove them as needed.

6. **Test it.** Describe a task that the skill should address. Open the steps Claude took, look for one that loads the skill, and compare the outcome with what you expected. When something is off, ask Claude to update the skill with your changes, and repeat until it works effectively.